Product usage, engagement and intent signals are the kinds of real signal data said to underpin a set of outputs in Claude: strategic account plans, targeted prospect lists, and weekly briefings for every upcoming call. That claim comes from the Claude marketplace listing for the Common Room plugin, which says the grounding is there "so every output reflects what's actually happening in your accounts."